Coding and reasoning go to Claude running as a cloud agent, and the company contributes its domain expertise. That expertise covers instrumenting product analytics, making the best use of the resulting data, and recognizing good product usage. Zain Lakhani described this division of labor in a Q&A with Anthropic, saying "We don't want to be a coding agent company." He was speaking as Chief AI Officer of Pendo, which found this out while building its Novus product.